Before running her first memory reorganization, Ingrid, who built an agent for a landscaping company, wants to know where the result will land. She has not set any option about it and wonders whether the job writes into an existing store or a new one.

The Claude API's beta Dreams feature controls this with `output_behavior`. A dream is an asynchronous job that uses past sessions to produce a reorganized version of a memory store, and `output_behavior` sets which memory store it writes its result to. There are two options, `create_new` and `update_existing`:

```
BetaOutputBehavior = BetaOutputBehaviorCreateNew or BetaOutputBehaviorUpdateExisting
```

When a create request to `POST /v1/dreams` leaves `output_behavior` out, it defaults to `create_new`. Ingrid's request omits it, so she gets `create_new`. To get `update_existing`, she has to set it in the request.